**Headless means foreground, period. Right?**

*Scripting hill-climbing evals with no chat UI, so I figured backgrounding was pointless everywhere.*

That holds for only one of the two headless modes. In a one-shot `-p` run, background work is stopped when the run ends, so a backgrounded eval could be cut off, and the hill-climbing eval runs in the foreground instead. An SDK session that stays open is headless too, yet there the eval is launched just as in an interactive session: one `Bash` call running the eval command with `run_in_background: true` and a `timeout` covering the run, normally at most 7200000 ms. The deciding question is whether the session stays open or ends after a single shot.